**Q: I've got two IDs in my notes from setting up Claude Managed Agents and I forgot to label them. How can I tell which is which?**

Check the prefix. In Claude Managed Agents (beta), an ID beginning with `agent_` identifies an agent, and one beginning with `sesn_` identifies a session. The agent ID is what you read from `agent.id` after calling `client.beta.agents.create` in Python. The session ID belongs to a session created for that agent, and it is the one that the event methods take:

```python
session_id = "sesn_..."

with client.beta.sessions.events.stream(session_id) as stream:
    for event in stream:
        print(event.type)
```

`client.beta.sessions.events.send` also takes the `sesn_` value as its first argument.